**Decision guide: checking whether Managed Agents vaults fit a project**

Vaults let a developer register an end user's credentials for third-party services once and reference them by ID when creating a Claude Managed Agents session. They suit a product whose agent acts for many users and whose team does not want to run its own secret store or transmit tokens on every call. Four checks settle whether the feature can be adopted.

**1. Platform.** Vaults are offered through Managed Agents on three platforms: the Claude API, Claude Platform on AWS, and Claude Models on Google Cloud (Anthropic managed). The status is beta on each of them.

**2. Model.** Choosing a model does not change the maturity level. Vaults are in beta on every model, because they belong to the Managed Agents API, which has beta status for all models. A project that accepts only non-beta features cannot get around this by switching, for example, from `claude-sonnet-4-6` to `claude-opus-5`.

**3. Zero data retention (ZDR).** Vaults and Managed Agents are not eligible for ZDR. The exception is self-hosted Managed Agents under Legacy ZDR. Sessions are stateful resources, and their transcripts persist until you delete them, so plan for transcript deletion as a step of your own.

**4. HIPAA.** Vaults are not HIPAA-eligible, and neither is any other Managed Agents sub-feature. Leaving vaults out of a design therefore does not make the rest of Managed Agents eligible.

The ZDR and HIPAA statuses in checks 3 and 4 apply to the endpoints `/v1/agents`, `/v1/sessions` and `/v1/environments`. A project that passes all four checks can create a vault per user and pass its ID in `vault_ids` at session creation.